While planning a Zoom meeting feature, a technical artist who mostly works in Blueprint nodes copies a function name from a C++ colleague's notes and assumes she can call the same thing from her graph. The Zoom plugin for Claude, a partner-built plugin in the anthropics/knowledge-work-plugins repository, addresses this in the Blueprint/C++ guardrails of its Unreal Meeting SDK join/start pattern. The first guardrail says: "Confirm node/function exists in selected wrapper mode."

In practice she identifies which mode of the SDK's wrapper the project has selected, then checks that each node or function she plans to use is present in that mode. A name in someone else's notes is not that confirmation. The check applies in either direction, covering a Blueprint node as well as a C++ function.